**The `networking` setting of a Claude Managed Agents environment**

`networking` belongs to the environment, the sandbox config in Claude Managed Agents, and governs which hosts the agent can reach. Always give it an explicit value instead of depending on the API default. The preferred value is `limited`, with only what the job needs allowed. The value `unrestricted` is reserved for one case: the agent has to reach hosts that cannot be listed in advance.